Your authorization server's own log can show why it turned down a grant from Claude, which the error in the thread leaves unsaid. The record to find is the `POST` made to the token endpoint around the time of the request. That lookup is the diagnostic step when an authorization server connected through Claude Tag's federated agent access produces HTTP 502 with a reason starting `injection failed`.